The native Claude API is the platform where Anthropic's 128 MB request size limit for the Messages API and the Token Counting API applies. Other platforms were not raised to that figure and keep their original limits. Those limits run from 20 MB on Amazon Bedrock to 32 MB on Microsoft Foundry.